Questions about a company can be answered from the saved library in the FDE App plugin, with a citation of the document behind the answer, according to the plugin's Claude marketplace listing. The same component is said to give advice on decisions and to map, plan and scope changes. FDE App names this component "consult".